# Code review: a Homebrew maintenance script for Claude Code

A teammate installed Claude Code from the `claude-code@latest` Homebrew cask and submitted this script for weekly use:

```bash
brew upgrade claude-code
```

**Comment 1: the script is needed, but it names the wrong cask.** Homebrew installations of Claude Code don't update themselves by default, so a manual upgrade is correct. The command has to match the installed cask, though. `claude-code` tracks the stable channel and `claude-code@latest` tracks the latest channel, so this machine needs `brew upgrade claude-code@latest`.

**Comment 2: add a cleanup step.** After an upgrade, Homebrew leaves the old versions on disk. Running `brew cleanup` periodically reclaims that space.

The revised script:

```bash
brew upgrade claude-code@latest
brew cleanup
```

**Comment 3: an upgrade can fail right after an update notice.** This is a known issue. Claude Code may announce a new version before package managers such as Homebrew have it. If the upgrade fails, wait and run it again later.

**Comment 4: Claude Code could run the upgrade line itself.** With `CLAUDE_CODE_PACKAGE_MANAGER_AUTO_UPDATE` set to `1`, it performs the Homebrew upgrade in the background once a new version is available, then prompts for a restart on success. Only the Claude Code package is upgraded. The setting covers WinGet too, where it stands in for `winget upgrade Anthropic.ClaudeCode`, although that upgrade may fail during a session because Windows locks the executable, and Claude Code then shows the command to run by hand. Teammates on apt, dnf, or apk gain nothing from it, since those upgrades require elevated privileges and remain manual.